Darnell's team formats code automatically after each edit that Claude Code makes, using a PostToolUse hook, which runs after a tool call. Darnell often types a new message while Claude is still working, and he asks whether a tool call that completes after his interruption still triggers the formatter.

Since Claude Code 2.1.319, it does. That release changed PostToolUse hooks to run on tool calls that finish after a new message interrupts the turn. In this case the hook gets up to 10 seconds to finish.

The time limit is the part Darnell has to plan around. If his formatting hook needs longer than 10 seconds, it exceeds what Claude Code allows for hooks on these late-finishing calls, so he should keep the hook quick.